**Q: How can I tell after the fact whether a Claude Code subagent compacted, and how big its context was when it happened?**

Check the subagent's transcript. Claude Code stores each one as `agent-{agentId}.jsonl` under `~/.claude/projects/{project}/{sessionId}/subagents/`, and it logs compaction events in those files. Look for a system entry whose subtype is `compact_boundary`:

```json
{
  "type": "system",
  "subtype": "compact_boundary",
  "compactMetadata": {
    "trigger": "auto",
    "preTokens": 167189
  }
}
```

Inside `compactMetadata`, the `preTokens` number answers your second question: it is the count of tokens in use before the compaction occurred. In this entry, the subagent had used 167,189 tokens when it compacted.